A volunteer named Oluwaseun sets up a program to attend his neighborhood association's online meetings. On a minimal Linux install it refuses to launch, reporting two files it can't find:

```
libxcb-image.so.0 not found
libxcb-keysyms.so.1 not found
```

These are XCB libraries, which the Zoom Meeting SDK on Linux requires. The Meeting SDK Linux reference in the partner-built Zoom plugin (anthropics/knowledge-work-plugins) gives an install command for each distribution:

```bash
# Ubuntu
apt-get install libxcb-image0 libxcb-keysyms1

# CentOS
yum install xcb-util-image xcb-util-keysyms
```

The package names differ between the two systems. Ubuntu uses `libxcb-image0` and `libxcb-keysyms1`, while CentOS uses `xcb-util-image` and `xcb-util-keysyms`. Oluwaseun checks which system his machine runs, finds that it is Ubuntu, and runs the `apt-get` command before starting the program again.